**Q: What in a repository makes the claude-automation-recommender skill suggest AWS MCP?**

Four conditions are listed for it. AWS MCP is the Model Context Protocol server that this skill, from the Claude Code Setup plugin, considers best for AWS infrastructure management. It recommends the server when a project has any of these:

- The AWS SDK in its dependencies, seen as `@aws-sdk/*` packages
- Infrastructure as code, such as Terraform, CDK or SAM
- Lambda development, meaning serverless functions
- S3 or DynamoDB usage, which the skill groups as cloud data services

A repository with Terraform files and a Lambda function, for example, matches two of the four.